The laptop of a hobbyist game developer turns sluggish whenever the simulated iPhone is showing next to her Claude conversation. She'd accept a rougher picture, but she worries that reducing quality would change how her puzzle game behaves in testing.

It won't. The iOS Simulator pane in Claude Code Desktop (public beta, macOS) shows a live video stream of the device. If the pane's **View** menu lists **Frame rate** and **Resolution**, those two settings tune that stream, and she can lower either one when the pane strains her Mac. Both affect only how the pane displays the device. The app itself runs the same way as before.

The entries may not be in her **View** menu, so she should check there first before counting on them.